# How an MCP client discovers, calls and refreshes tools

In the Model Context Protocol (MCP), specification version 2026-07-28, a tool is a function that a server exposes for a language model to invoke. Three parties take part in its use: the LLM, the client and the server.

## The basic cycle

Discovery comes first. The client sends `tools/list`, and the server answers with its list of tools. The LLM then selects the tool to use. The client invokes it by sending `tools/call` to the server, receives the tool result, and hands that result to the LLM to process.

## When the tool set changes

A server's tools may change over time. A server announces that it will report such changes by declaring `listChanged` in its `tools` capability. The updates then follow four steps:

1. The client sends `subscriptions/listen` with `toolsListChanged: true`.
2. The server replies with `notifications/subscriptions/acknowledged`.
3. After the tool list changes, the server sends `notifications/tools/list_changed`.
4. The client sends `tools/list` again and receives the updated tools.

Step 3 is a SHOULD-level requirement with two conditions. It applies to servers that declared `listChanged`, and the recipients are the clients that opened a `subscriptions/listen` stream with `toolsListChanged: true`.

## The notification

```json
{
  "jsonrpc": "2.0",
  "method": "notifications/tools/list_changed",
  "params": {
    "_meta": {
      "io.modelcontextprotocol/subscriptionId": "listen-1"
    }
  }
}
```

The subscription's identifier, here `listen-1`, sits in `params._meta` under the key `io.modelcontextprotocol/subscriptionId`. This message holds no tool definitions, and the client obtains the new list through the follow-up `tools/list` request.